On a busy Monday, a team lead at a software company has three chores waiting in three different places: a customer record to update in the CRM, a pull request (PR) to approve, and an IT ticket to close. He wonders whether one assistant could handle all of them without him opening each app. The Natoma plugin in the Claude marketplace is described as doing this. According to its listing, Natoma connects Claude to an organization's internal tools, enterprise apps and data, so that Claude can search knowledge and take real-world actions from a single interface. The listing names updating CRMs, approving PRs and resolving IT tickets as examples, which are the three jobs on his list. He adds it through the listing's "Add to Claude" link.